**Q: If I edit the prompt for the Slack × Claude Managed Agents quickstart's bot and reapply, I get a new version of the existing agent, not a second agent. Correct?**

Correct. To change the model, prompt or tools of the agent in `managed-agents/slack` (anthropics/claude-quickstarts), edit its file, `agents/slack-assistant.md`, and then run the `ant` CLI's apply command with no arguments:

```bash
ant apply
```

A bare `ant apply` reconciles every file that the lockfile tracks and publishes a new version of the same agent. The lockfile is `claude-lock.json`, where the agent and environment IDs were recorded at creation. Note the scope: the command covers all tracked files, not only the one you just edited.